An IT administrator, Rosa, can reach the company's internal MCP server from her laptop, yet it times out whenever she adds it in Claude Desktop. She assumed a desktop app would use her office network.

Claude's custom connectors reach a remote MCP server from Anthropic's cloud infrastructure, not from the user's device. That holds even in Cowork and Claude Desktop, which run locally. A server behind a corporate firewall, on a private network, or otherwise unreachable over the public internet fails to connect unless it uses an MCP tunnel.

Rosa can fix this by allowlisting Anthropic's IP ranges in the firewall. If her company is on an Enterprise plan, she can use an MCP tunnel instead.